**Delight.ai's agent roadmap: the starting point compared with the goal**

In an Anthropic case study interview, Sendbird software engineer Clara Park set out where the team behind Delight.ai, a customer support AI agent product, intended to go next. She named three directions and called Zero-Touch Improvement the largest. All three were described as plans.

| Direction | Situation or constraint Park described | Goal Park described |
|---|---|---|
| Zero-Touch Improvement | Customers had to come to Delight.ai to diagnose a problem and deploy a fix. | The agent learns continuously, customers see what is going wrong and why, and fixes happen with no human in the loop. |
| Voice | Even a small delay breaks the feeling of a real conversation. | Latency is treated as the product itself. |
| Memory | Most agents in the market, by her account, still began every conversation from zero. | The agent already knows a returning customer's history and what has been resolved. |

The three rows address different people. Zero-Touch Improvement concerns the businesses that deploy Delight.ai's agents. Park summarized it as "AI improving AI" and said the team wanted those customers to own diagnosis and fixes themselves.

Voice and memory concern the person talking to the agent. On voice, Park said that "latency isn't just a metric, it's the product." On memory, she framed the change as "the shift from a support interaction to a relationship with the brand," because the agent would no longer meet a returning customer as a stranger.